The **Update existing sessions** step of a Claude Managed Agents risk detection investigation deals with sessions that began before the fix. Such sessions keep their original tools, whatever was changed on the flagged agent afterward. An administrator first interrupts any sessions that are running. Each of the agent's sessions then gets one of two treatments: its tools are updated, or it is archived. Archiving is irreversible, and the archived session can lose its files.